**I assumed the ZoomInfo connector for Claude only searches companies, not individual people. Is that right?**

No, it covers both. According to ZoomInfo's listing in the Claude marketplace, the connector lets users search 100M+ companies and 500M+ professionals, so the people side is the larger of the two figures. Searches are made with natural language, meaning a user describes the kind of company or person wanted in ordinary words within the Claude conversation. ZoomInfo's listing also says the connector can track job changes and employment history. Its tool list reflects the split, with `search_companies` and `search_contacts` appearing as separate tools.